To learn when the default Claude Code managed settings were most recently changed, a Claude Enterprise organization calls the beta Claude API endpoint `GET /v1/organizations/claude_code/managed_settings/rbac_group_default` and reads an RFC 3339 timestamp such as `"2019-12-27T18:11:19.117Z"`. An organization with no defaults set sees `null` in its place. The timestamp sits in the `updated_at` field of the returned `BetaClaudeCodeRBACGroupDefaultManagedSettings` object.